Teachers using a lesson-planning assistant say the plans are good but the wait is too long for back-and-forth editing. The developer ran his previous model at its `xhigh` setting and worries that turning anything down on Claude Fable 5 will ruin the quality.

Lowering effort is the right move here. Effort is the main Claude Fable 5 control for balancing intelligence, latency, and cost, with levels that include `low`, `medium`, `high`, and `xhigh`. Lower settings on Claude Fable 5 still perform well, and they often exceed what prior models achieved at `xhigh`.

Two situations call for reducing effort: a task completes but takes longer than necessary, or a quicker, more interactive working style is wanted. The lesson planner meets both conditions, so the developer can step down to `medium` or `low` for these editing turns.